# Questions and Answers About the IronFlock Connector

**What is it?**
IronFlock is a connector offered in the Claude marketplace. Its listing says that it "brings the physical world into Claude" by connecting AI assistants to industrial machines, IoT (Internet of Things) devices, edge applications and operational data. The stated aim is to carry real-world manufacturing insights into AI workflows.

**Who is it for?**
According to IronFlock's listing, the connector serves developers, system integrators, production teams and engineers, who work with their connected infrastructure by way of Claude.

**Which tools deal with apps?**
The listed tools include seven with an app in their name. Three refer to changes: `create_app`, `edit_app` and `delete_app`. The other four begin with check or get: `check_app_status`, `get_app_details`, `get_app_logs` and `get_app_repository`.

**Are there tools for releases and builds?**
Yes. The list has `create_release`, `edit_release`, `cancel_release` and `delete_release` for releases, and `get_build` for builds.

**Can it set up alarms?**
Configuring alarms is one of the listed capabilities, and it appears together with configuring automated data transformations.

**How does a user reach the machines themselves?**
IronFlock states that users can interact with connected machines through application-specific tools.

**Does it help with planning a deployment?**
The listing covers two tasks of that kind. A user can discover industrial IoT applications, and a user can estimate deployment costs.